**Privilege Log Reviewer**

The Privilege Log Reviewer is an agent in the `litigation-legal` plugin of Anthropic's Claude for Legal repository. It performs a first-pass privilege log review, making the obvious calls and raising flags for attorney review. As with every output of these plugins, the result is a draft and not a legal conclusion. The command is:

```
/litigation-legal:privilege-log-review
```